A `409` response from the Claude Tag API (beta, Claude Enterprise only) when you add or update a credential can signal a forbidden overlap within the Bundle. There are two such overlaps. In the first, the credential has exactly the same hosts and path prefixes, in any order, as another credential that isn't read-only. In the second, it covers a host that a read-only credential covers, whatever their paths. A read-only credential is one that the API can read but can't update or delete.